**Q: Our work items are in Jira and our designs are in Figma. If we adopt Claude Code with Markdown files like `spec.md` and `plan.md`, do we have to abandon those tools?**

You don't. Claude Academy's AI-native SDLC playbook recognizes that Jira, requirements tools, Figma and change boards are hard to displace, because auditors and regulators already accept them and other teams depend on them. The AI-native process has to fit around what exists. The playbook's rule is to name one system the source of truth for each artifact the process produces, with the other systems holding a copy or a link. The choice can differ per artifact, so the repository could be authoritative for one document while a legacy tool is authoritative for another.